Before sending a failed message read again, a platform offering Enterprise Frontier Safeguards (EFS) on Claude Platform can ask two questions. Has the message's workspace ever been linked to a user profile, now or in the past? If so, neither a key nor an access token is able to read it. Is the credential an access token, used in the organization that carries the customers' traffic? If so, it can't read the message there either. A yes to either question means the 404 error will survive any retry.